"I've never programmed anything. Is it realistic for me to release a real app, and do I need a huge staff to build something valuable?" A restaurant manager asks this before committing his evenings to a scheduling product.

Anthropic's "The Founder's Playbook: Building an AI-Native Startup" addresses both halves of his question, starting from its claim that AI is reshaping how startups are built. On coding, the playbook states that founders who have never written a line of code are shipping production applications today, meaning software in real use. On headcount, it says the lean 10-person unicorn (a unicorn being a startup valued at a billion dollars or more) "has gone from scrappy underdog story to deliberate plan of action." In Anthropic's account, then, a very small team is something founders now plan for on purpose.